**Q: Child processes inherit descriptors, so surely the program I sandbox with srt can read the `--control-fd` channel, or even loosen its own config through it?**

It can't, because the sandboxed command does not receive that descriptor. `--control-fd` is the Anthropic Sandbox Runtime's channel for config updates while a command runs, and srt keeps it out of the sandbox on every platform.

On macOS and Linux, srt points that descriptor slot at `/dev/null` for the command, so nothing inside the sandbox can read the updates or write a config of its own. On Windows, the command is spawned with the three standard streams alone, so the control descriptor is not among the ones it is handed.